Zoom refresh tokens, which renew expired access tokens in user-based OAuth flows, have a lifetime that can vary, according to the zoom-oauth skill in the partner-built Zoom plugin (anthropics/knowledge-work-plugins). The skill says about 90 days is common for some user-based flows. It advises treating the lifetime as configuration or behavior that can change, and relying on runtime errors together with a fallback that has the user authorize again.